**Code execution tool and the web tool exemption**

Anthropic's code execution tool gives Claude a sandboxed container for Bash commands and file operations on the Claude API. Its price depends on the other tools in the same request. If `web_search_20260209` or `web_fetch_20260209`, or a later version of either, is included, the developer pays the standard input and output token costs and nothing extra for code execution. The exemption covers code that Claude runs directly as well as the code behind dynamic filtering of web results. A request that has neither tool is billed for execution time.